A game studio's build agent, running on Claude Fable 5.2, spawns helper agents for minor chores, and they consume much of the token spend. The developer has already reviewed the prompt lines that encourage delegation.

The next step is a new description for the subagent tool, the tool that starts those helpers. It should cover three things:

- what a subagent adds to the cost of a session
- when delegation is worth it and when it isn't
- how to brief a subagent that the model starts

If Claude Fable 5.2 delegates too much, the description should say more about what a subagent costs in this studio's setup, and the developer should test the change. In Anthropic's testing at `high` effort, a longer description focused on cost roughly halved the number of subagents compared to a shorter version. Tool description changes belong in new conversations only.